A person who keeps security data in a Defense.com portal may want to ask Claude which threats are still open, what security issues exist, or where remediation stands. Claude needs a connection to the portal to answer such questions. The Claude marketplace lists a plugin that supplies this connection for viewing and querying the portal, and its name is Defense.com Threat Analysis.